Letting an operator approve a merchant agent's changes by typing in chat leaves enforcement to the model alone, which is why the commerce-builder command `/scaffold-commerce-agent` advises picking that mode only after the evals have run on the model being shipped. That mode is `require_host_approval` set to `False`. The default, `require_host_approval=True`, makes `apply_change` fail unless the approval surface has marked the change approved, regardless of chat. The surface itself, whether a review queue, a console prompt, a portal button, or none yet, is stored in `MerchantAgentConfig.approval_surface`.